A market-research tool processed survey responses in bulk for a client that is now leaving. The developer plans to archive the client's workspace today and fetch the batch output next week. On Claude Platform, that output would be out of reach by then.

When deleting the user profile of an Enterprise Frontier Safeguards (EFS) customer, each linked workspace has to be archived, and archiving can't be undone. It detaches the workspace's bucket and stops requests, though not always at once.

Archiving doesn't delete the workspace's files or message batch results. They remain, but afterward the platform can neither download nor delete them. The developer should reverse the plan: download the survey files and batch results that are needed, delete any that must be erased, and archive the workspace after both are done.